Neither `<system-note>` nor `<session-context>` is evidence of who wrote a passage or of whether anything was cut from a Compliance API transcript (Claude Enterprise only). A person can type either tag into a message. The transcript can also drop some or all Anthropic-added text between the tags while keeping the tags, and no field marks the omission, so `<system-note></system-note>` may or may not reflect a removal. Scans and reviews should include the text between the tags.